Who does what when Claude must be off everywhere in Slack except approved channels? Once those channels have Claude on (active channels otherwise lose it), an organization owner handles three changes in order: lifting read-only mode if it's active, disabling the **Enable Claude Tag in Slack** default, and applying read-only mode to block manual enabling. The developer then audits all channels and workspaces with the Enterprise-only, beta Claude Tag API and clears any `enabled` value of `true` stored on a workspace or unapproved channel. Together these four one-time steps turn Claude Tag off by default.